Before relying on a Claude model in an application, a developer may want to know where it stands in its lifecycle and what Anthropic has committed to regarding its retirement. Claude Haiku 5.5, for instance, carries a commitment to retire not sooner than October 7, 2027. Anthropic gathers lifecycle status and retirement commitments for all of its Claude models on a single page named Model deprecations, found at https://platform.claude.com/docs/en/about-claude/model-deprecations.